**Deal Desk decision guide: what to do when**

This guide covers common situations in Deal Desk, the Claude Managed Agents workshop app in Anthropic's `anthropics/cwc-workshops` repository.

**If you are stuck on an exercise,** compare your work with the reference. The `starter/` app ships with its UI, event reducer and provisioning done and its `app/api/` route handlers stubbed with TODOs. The `solution/` app is identical except that those handlers are complete.

```bash
diff -ru starter/app/api solution/app/api
```

**If you wonder whether `./bin/setup.sh` can be run again,** it can. The script is idempotent, so it picks up existing IDs instead of making duplicates. Expect one change, though: the coordinator agent, which leads the research sub-agents, is rebuilt at v1 each time. The Managed Agents call `agents.update` has no way to remove an existing `multiagent` block, so the script recreates the agent.

**If your shell exports a different `ANTHROPIC_API_KEY`,** it won't override the workshop's key. Each app has its own `.env`, synced from the repo-root `.env` by `setup.sh`, and `lib/anthropic.ts` reads the file directly so that the exported variable cannot shadow it.

**If you want to try MCP and Vaults,** enable the optional Linear feature. It lets the coordinator read open diligence issues from Linear over MCP, and the end user's Linear token stays in a Vault. Add `LINEAR_API_KEY` and `LINEAR_TEAM_ID` to `.env`, then run `./bin/seed-linear.sh`, which creates fictional diligence issues. Create a Vault containing that same token, set `VAULT_ID`, and toggle "MCP" on in the New Session modal. The feature can be skipped.